**Worked example: why more code changes can mean more incidents at Delivery Hero**

In the Claude customer story on Delivery Hero, Vice President of Platform Rodrigue Schäfer argued that when agentic engineering speeds up the development phase, the constraint shifts downstream. His reasoning was arithmetic: "If you churn out five times more changes to your production environment, you will have five times more incidents if the change failure rate remains at the same level."

The change failure rate is the share of changes that go wrong in production. The following numbers are invented for illustration and are not Delivery Hero's figures.

| Scenario | Changes shipped | Change failure rate | Incidents |
|---|---|---|---|
| Starting point | 100 | 2% | 2 |
| Five times the changes, same rate | 500 | 2% | 10 |
| Five times the changes, one fifth the rate | 500 | 0.4% | 2 |

The second row is Schäfer's case, and it depends on his condition that the rate stays where it was. The third row shows how far the rate would have to fall to hold incidents level.

The question mattered because Delivery Hero planned to lean more heavily on Herogen, its autonomous software delivery agent. Schäfer said the company wanted Herogen to produce every fifth merged pull request in 2026, compared with about 9% of all PRs at the time. He called this "a very ambitious target" and said it rested on a bet that LLMs, Claude especially, would improve. Alongside extending what Herogen can build, the team was putting investment into agent-driven operations and safer rollouts.